**What belongs on a checklist for a plugin archive downloader?**

*I'm reviewing a teammate's script that saves Claude Enterprise plugin zips. It takes the file name from the response header and treats a 200 as success. Anything wrong?*

Both choices can cause trouble with the Plugins API's `GET /v1/organizations/plugins/{plugin_id}/versions/{version}/content` endpoint.

First, the `Content-Disposition` file name is derived from the plugin's name and is not unique. Build the name from the plugin ID and version ID instead, as in this Python expression:

```python
f"{plugin_id}_{version_id}.zip"
```

Second, status `200` can accompany an incomplete download, and the response does not state the archive's size, so there is no expected length to compare against. The script should check that each saved archive opens before treating it as good. The endpoint needs an Enterprise Admin API key with `read:plugins`.